`time_bucket_width="1d"` splits results from the Usage and Cost Analytics API cost endpoint into days. Grouped by actor, each Claude Enterprise member gets one row for every day with usage, and the row's `starting_at` gives its date. This Python SDK call covers 2 weeks:

```python
client = anthropic.Anthropic()

cost_rows = client.beta.organization.analytics.cost.list(
    starting_at="2026-06-09T00:00:00Z",
    ending_at="2026-06-23T00:00:00Z",
    time_bucket_width="1d",
    actor_types=["user_actor"],
    group_by=["actor"],
    limit=1000,
)
```

Read all pages so that every member's series is complete.